Wedding guests use a toast-writing app built on the Claude API, and its developer grades each draft with a second Claude call acting as judge. The judge prompt says "respond with only JSON," yet the parser fails whenever the judge quotes a line of the toast in its explanation. She added a rule forbidding quotation marks, which made the explanations vaguer.

Structured outputs are the preferred fix for the judge call. She defines a JSON schema for the reply, with a score and a short explanation, and passes it in `output_config.format` instead of asking for JSON in prose. Free-text JSON breaks on unescaped quotes inside the explanation often enough to matter. With a schema, the parse is deterministic when the response's `stop_reason` is `end_turn`, so her grading script checks that value before it trusts the result.